The alts-brief skill in Anthropic's Claude for Financial Advisors plugin requires two sources reporting a fund at the same as-of date to agree: commitment and called-to-date exactly, NAV (net asset value) to rounding, and likewise any fact with no as-of date of its own, such as a lockup end or a call's due date. Beyond that, a disagreement is a genuine conflict. Claude picks neither figure and asks the advisor as a blocking question before the brief is finalized, not among the "For the advisor" questions the brief is written around. A brief written before the answer says it is a draft, with the conflict open.